**Q: Will the termination-review skill write memos in our house style, or does it force its own layout?**

It follows your style where it can. The `termination-review` skill in Anthropic's employment-legal plugin (claude-for-legal repository) matches the format of the seed termination memos referenced in the plugin's configuration.

If there are no seed memos, it uses a default template. That template opens with the work-product header, then has sections for the bottom line, high-risk flags with an escalation line, jurisdiction requirements, severance and release, and documentation. A Go / No-go call follows, with three possible outcomes:

```markdown
### Go / No-go

[Clear to proceed | Proceed with changes below | Hold — escalation pending]
```

The template ends with a checklist for term day.